**What happens before you sign in to a remote MCP server in Claude Code**

A remote MCP (Model Context Protocol) server that requires sign-in receives no client registration from Claude Code while the user has yet to authenticate. This has been the case since September 8, 2026, when version 2.1.265 moved the step. Authenticating with the server is now the point that has to be reached before Claude Code performs OAuth client registration.